The **Create key** dialog in the Claude Console collects four inputs for a new Developer API key, the secret that code uses to call Claude. The first is a name. The rest are settings:

- **Expires** defines how long the key lasts. This choice is permanent for that key.
- **Linked account** defines who the key acts as.
- **Scope** defines the workspace in which the key works.

Because **Expires** cannot be edited afterward, decide on the key's duration before finishing the dialog.